A code-review bot sets an effort level and `speed` on its requests to Claude. When a request is declined and moves to the backup model, the retry sometimes fails with a 400 error.

The beta refusal fallback middleware in the Claude SDKs doesn't adapt settings to the fallback model. An effort level or `speed` that the model doesn't support produces that model's 400 error. The remedy is to set suitable values on the fallback entry, the list item applied to that retry. For streaming, the TypeScript, C#, Java, and Ruby SDKs apply only an entry's `model` and `speed`, while Python, Go, and PHP apply all fields.

One setting is converted automatically:

```json
{"thinking": {"type": "between_tools"}}
```

The middleware sends this as `disabled` on the retry, unless the entry's own `thinking` applies.